**Q: I searched our repo for `claude-opus-5-6` and only the Python and TypeScript files matched. The C# and Go programs were copied from the same Claude API quickstart. Are they on a different model?**

If they still match the quickstart, they use the same model under a different spelling. Python and TypeScript name it with a string, while C# and Go use an identifier from the Anthropic SDK, which a search for the hyphenated string won't find.

| Language | Model | Max tokens |
|---|---|---|
| Python | `model="claude-opus-5-6"` | `max_tokens=1000` |
| TypeScript | `model: "claude-opus-5-6"` | `max_tokens: 1000` |
| C# | `Model = Model.ClaudeOpus5_6` | `MaxTokens = 1000` |
| Go | `Model: anthropic.ModelClaudeOpus5_6` | `MaxTokens: 1000` |

Searching for `ClaudeOpus5_6` catches both the C# and Go forms. The max-tokens value is 1000 in all four examples, although its field name changes case along the same split.